**Sessions start slowly even though the clone was found**

Suppose a Claude Code self-hosted runner logs `Prefetched repo found at`, so the clone you supplied in advance is in use, yet session startup remains slow. Look next at how much history that clone holds. If a session's branch forked earlier than the oldest commit in a truncated clone, the runner has to fetch the entire history of that branch. The question to answer is whether the clone is shallow. Self-hosted environments are available as a public beta to Team and Enterprise plans.